A standing dashboard is a living artifact that the Data Science team creates with Claude Data when a product launches, according to Kevin Martin's article "How the Claude Code team uses Artifacts." It pulls live data through connectors so the team can track KPIs and trend lines. The dashboard becomes the team's reference for what it knows about the product, and whenever the team wants to track another metric, it asks Claude to add it.